**Q: If my lead agent spawns a helper a few minutes in, the helper's timer starts from zero, right?**

Not in the Claude Cookbook's Python notebook "Multi-agent teams under latency pressure and budgets" (September 18, 2026). The clock there belongs to the whole team. The `create_subagents` handler, which the lead calls to spawn helpers, passes each helper the same `clock` object and the same `show_clock` setting that the lead has. A helper started about three minutes into the task sees something like `[elapsed 182s]` on its first turn, not `0s`.

Because `show_clock` is shared too, either every agent sees the clock or none does:

```python
show_clock = latency_pressure or budget is not None
```

With neither latency pressure nor a latency budget turned on, no agent gets a clock line.